Hana manages the website of a small museum. A freelancer without write access sends changes from their own copy of the repository, and the security review fails every time. She asks whether a switch lets it proceed.

The Claude Security GitHub action has one:

```yaml
          dangerously_scan_external_branches: true
```

This input lets the action go on for every pull request whose branch is in another repository, which covers all such submitters and not only the freelancer. The plugin's CI guide says "We do not encourage it", and says to use it only if a person with write access trusts the submitter. An outside author could steer the scan to run the branch's code and spend the model credential.

The guide names a better option. Hana, who has write access, reads the change and opens a pull request from a branch of her own repository.